**Q: I'm new to MCP and learn best from examples. What does a whole sampling request with tools look like?**

Sampling lets a Model Context Protocol server ask the client's LLM for a generation. This request asks about two cities and offers one tool:

```json
{
  "method": "sampling/createMessage",
  "params": {
    "messages": [
      {
        "role": "user",
        "content": {
          "type": "text",
          "text": "What's the weather like in Paris and London?"
        }
      }
    ],
    "tools": [
      {
        "name": "get_weather",
        "description": "Get current weather for a city",
        "inputSchema": {
          "type": "object",
          "properties": {
            "city": { "type": "string", "description": "City name" }
          },
          "required": ["city"]
        }
      }
    ],
    "toolChoice": { "mode": "auto" },
    "maxTokens": 1000
  }
}
```

`toolChoice` is optional, and it is an object with a `mode` field. The client must have declared `sampling.tools`. If you're starting a new project, note that sampling is deprecated as of protocol version `2026-07-28` and new implementations SHOULD NOT adopt it.